**Q: If I query `ancestor` with a page ID in Confluence, I get the whole subtree under that page, not only its immediate children, right?**

Right. In CQL (Confluence Query Language), `ancestor = <pageId>` returns all descendants of the page. The API reference in the confluence plugin of Anthropic's claude-tag-plugins repository shows it alongside two other common patterns:

```
ancestor = 12345
type = attachment AND container = 12345
type = page AND space = ENG AND label = "howto"
```

The first line returns every descendant of page 12345. The second uses `container` to return the attachments on that page. The third filters pages by space key (`ENG`) and by label (`howto`). Queries like these go in the `cql` parameter of the v1 search endpoint `GET /rest/api/content/search`.